`system` is one of three top-level fields that configure an agent in Claude Managed Agents under `managed-agents-2026-04-01`; the others are `model` and `tools`. They are sent to `POST /v1/agents` and hold the system prompt, the model and the tool list. A session can replace them for itself alone by using the `agent_with_overrides` form of its `agent` field.

```json
{
  "name": "Code Reviewer",
  "model": "claude-opus-5-6",
  "system": "You are a senior code reviewer. Be thorough and constructive.",
  "tools": [
    {
      "type": "agent_toolset_20260401",
      "default_config": { "permission_policy": { "type": "auto" } },
      "configs": [
        { "name": "web_fetch", "enabled": false },
        { "name": "web_search", "enabled": false }
      ]
    }
  ]
}
```